Five questions define thorough testing of an MCP server. Does it execute correctly with both valid and invalid inputs (functional testing)? How does it interact with external systems (integration testing)? Are auth, input sanitization and rate limiting validated (security testing)? How does it behave under load and with timeouts (performance testing)? Are errors reported and cleaned up properly (error handling)? The five areas make up the Testing Requirements in the best practices reference of the mcp-builder skill, in Anthropic's `anthropics/skills` repository.